**Q: The turn before my Claude agent's call cap returns three tool results. Which one gets the "next call is your last" note?**

All three, if you use the in-message form: the note goes at the end of each of that turn's tool results. The other option is to send it as a new message. These are the placement rules of an elapsed-time clock shown to the model, where a new message is preferred (a mid-conversation system message if the model accepts one) and earlier content is never rewritten, so the cached prefix still matches.

Read the target model's migration guidance before adding the note. Some models treat application-inserted text inside or straight after a tool result as a possible prompt injection.